Retrying different forms of a Facebook URL is the wrong response once QuickDesign's slug-resolve probe has failed; the QuickDesign skill directs Claude to stop and ask the user for the numeric page ID. The skill notes that this happens even with real URLs, citing `facebook.com/bombas` for Bombas. The sign that the Playwright probe has given up is a 400 response reading `Could not resolve "..." to a numeric Facebook page ID`, returned by `quickdesign spy add <slug-url>`.